The monitoring plan for a video-captioning service has one line about customer storage: "wait for a message from Anthropic." A reviewer asks what happens if that message never shows up.

The service offers Enterprise Frontier Safeguards (EFS) on Claude Platform, and some studios hold their own key or bucket. Anthropic usually emails the service's organization about a revoked or disabled key or a bucket that fails its daily check, but email shouldn't be the sole signal. Two additions strengthen the plan. First, each studio with its own bucket is asked to check that new objects continue to arrive there. Second, on Claude Platform the service can subscribe to encryption key events and customer-owned storage events. Once a failure is known, the service tells the studio holding that key or bucket, and recovery is the same as for any failed key or failed bucket.